# Help desk questions about git marketplaces in Claude Desktop on 3P

These answers cover plugin marketplaces, the catalogs of Claude plugins that Claude Desktop on 3P clones from a git repository.

**Git works in my terminal. Why does the marketplace fail?**
Settings you made with `git config --global` are skipped by the clone, which reads the system-level configuration. Only the separate lookup of a `"userGit"` credential, the kind taken from your own git credential helper, reads both levels.

**My Windows device has several gits. Which one counts?**
The first `git` on your `PATH`. Every installation has its own system-level file, so run `git config --system --show-origin --list` in your terminal to see that git's settings and the path of the file behind each.

**What does "host git credential helper returned no credential" mean?**
The entry uses `"userGit"`, and your helper supplied nothing for the repository's host. Run `git ls-remote <repository URL>` yourself and finish the sign-in so the helper stores the credential. Then click **Retry** in the banner on the **Plugins** page.

**Does Claude Desktop alter what git trusts?**
Sometimes. If the system-level `http.sslCAInfo` names a certificate file, git receives a copy with the authorities that Claude Desktop distrusts removed. Apple's git on macOS gets the same treatment for its default certificate file, though it still accepts certificates that macOS trusts. In other cases, such as git using the certificate store of Windows or Linux, nothing changes.

**Syncing stopped, but my plugins are still there. Is that related?**
It can be, where git uses the copy and the host's certificate leads only to a distrusted authority. Either the host gets a certificate from another authority, or the system-level `http.<url>.sslCAInfo` is set to a certificate file that lists the authority.